At a craft brewery, an agent already runs its fermentation-report scripts on a computer in the cellar office. The next feature needs tools from an MCP server, and the developer wants to know which ways of connecting remain open now that execution is local.

With Claude Managed Agents (beta), a session on a self-hosted environment has three routes. It can use a public MCP server. It can use a private one through an MCP tunnel, the feature that controls how Anthropic reaches MCP servers in your network. Or it can skip the tunnel: wrap the MCP server as custom tools and have the environment worker, the process that runs tool calls on your host, serve them.

If the brewery wants both execution and tool access to stay inside its own boundary, the matching setup combines the self-hosted sandbox with an MCP tunnel.